A product manager who uses Claude Code for small copy changes finds the answer buried under screens of file reads and shell output. She scrolls past all of it every time.

The `/focus` command toggles the focus view, which shows three things only: her last prompt, a one-line tool-call summary with edit diffstats (brief figures on the edits), and the final response.

```
/focus
```

How long it lasts depends on where she runs it. In the terminal, `/focus` requires fullscreen rendering and stays in effect across sessions; setting `viewMode` in settings overrides it. From a Remote Control client, it lasts for the current session only and requires Claude Code v2.1.281 or later.